**Bedrock says `enabled`: is Enterprise Frontier Safeguards running?**

*Amazon Bedrock lists Enterprise Frontier Safeguards as `enabled` for us, so I told my manager the rollout is finished. A colleague says it isn't. Who's right?*

Your colleague is right if you haven't yet connected storage. Enterprise Frontier Safeguards (EFS) on Amazon Bedrock, currently in beta, goes live only after you connect an Amazon S3 bucket of your own. Bedrock can display `enabled` before that happens, so the status alone proves nothing about whether EFS is live. Check that your bucket is connected, using AWS's setup guide for the storage steps.

One model has an exception: Claude Opus 5.6 needs no bucket if AWS confirms that zero data retention is on for it.